**Q: I attached an uploaded file to my Claude API session and didn't say where to put it. Where does it land in the container, and can I pick a friendlier location next time?**

With no location given, the file is mounted at `/mnt/session/uploads/<file_id>`. A file with the ID `file_011CNha8iCJcU1wXNR6q4V8w` would appear at `/mnt/session/uploads/file_011CNha8iCJcU1wXNR6q4V8w`.

To choose the location, add `mount_path` to the body of the beta Add Session Resource request (`POST /v1/sessions/{session_id}/resources`). This optional parameter accepts a string or null, and a string must be 1 to 4096 characters long:

```json
{
  "file_id": "file_011CNha8iCJcU1wXNR6q4V8w",
  "type": "file",
  "mount_path": "/uploads/receipt.pdf"
}
```

That request places the file at `/uploads/receipt.pdf` in the Managed Agents session's container.